**Tool definitions, `/advisor` and the Claude Code prompt cache**

Tool definitions belong to the system prompt layer, the first part of every Claude Code request. The prompt cache matches the start of a request exactly, so when the set of tool definitions changes between turns the cache is invalidated. The advisor tool is an exception to this rule. Its definition is placed after the cache breakpoint, which means that enabling or disabling `/advisor` leaves the cached prefix intact.